**A thinking block is just part of the message history, so I can load a saved Claude Fable 5.2 conversation under any account, correct?**

Not if you want to keep the reasoning. The API drops Claude Fable 5.2 thinking blocks (the `thinking` blocks that carry the model's reasoning) when another account produced them. A conversation saved under one account and replayed through an unrelated one loses those blocks.

Replay each stored conversation through the account that produced it, or through an account linked to that one. If your archive holds conversations from several accounts, record which account generated each conversation so your replay code can route it correctly. The same rule applies to Claude Mythos 5.2 thinking blocks.